**New to this. Do all the requests in one Claude batch need to be the same kind? I have image descriptions, article summaries and some tool-using requests.**

They can all share one batch. Claude's Message Batches API, which takes many Messages requests at once and processes them asynchronously, handles each request independently of the rest. Because of that independence, different types of requests can be mixed freely within a single batch. Your vision requests, text summaries and tool use requests need no sorting into separate submissions. The combined batch still has to fit the usual cap of 100,000 requests or 256 MB, whichever is reached first.